In-house privacy teams that review DPAs (data processing agreements), draft DSAR (data subject access request) responses, produce PIAs (privacy impact assessments) and compare regulations against policy have a dedicated plugin in Claude for Legal. Its work rests on a practice profile learned from three of the team's own documents: the privacy policy, the DPA template and one reference PIA. Anthropic publishes it as `privacy-legal`, the Privacy Counsel Plugin, in the GitHub repository anthropics/claude-for-legal.